A Maven build that should call Claude Models on Google Cloud (Google managed) with the Anthropic Java SDK lists two dependencies, and a Gradle build needs the same two:

```xml
<dependency>
    <groupId>com.anthropic</groupId>
    <artifactId>anthropic-java</artifactId>
    <version>3.27.0</version>
</dependency>
<dependency>
    <groupId>com.anthropic</groupId>
    <artifactId>anthropic-java-vertex</artifactId>
    <version>3.27.0</version>
</dependency>
```

With those in place, Java code works through `VertexBackend`. For C#, a single command, `dotnet add package Anthropic.Vertex`, is the install step, and the class it provides for this Google-operated offering is `AnthropicVertexClient`.